`client.beta.agents.create()` builds a reusable Claude Managed Agents (beta) agent from a `name`, a `model`, a `system` prompt and a `tools` array. In this TypeScript code reviewer on `claude-opus-5-6`, `tools` holds the built-in toolset and a developer-defined `run_tests` tool. Under the `auto` permission policy, a call can pause for approval.

```typescript
const agent = await client.beta.agents.create({
  name: "Code Reviewer",
  model: "claude-opus-5-6",
  system: "You are a senior code reviewer.",
  tools: [
    {
      type: "agent_toolset_20260401",
      default_config: { enabled: true, permission_policy: { type: "auto" } },
      configs: [
        { name: "web_fetch", enabled: false },
        { name: "web_search", enabled: false },
      ],
    },
    {
      type: "custom",
      name: "run_tests",
      description: "Run the test suite",
      input_schema: {
        type: "object",
        properties: {
          test_path: { type: "string", description: "Path to test file" },
        },
        required: ["test_path"],
      },
      permission_policy: { type: "auto" },
    },
  ],
});
```